After fetching the first batch of teams from a Claude Enterprise (claude.ai) organization, a developer at a packaging supplier sees a strange string at the end of the response. She considers decoding it, or simply sending `page=2`.

The string is an opaque cursor, a value meant to be handed back rather than interpreted. Admin API group lists and custom-role lists both page this way. The response's `next_page` value goes, unchanged, into the `page` parameter of the following request:

```
GET /v1/organizations/rbac_groups
GET /v1/organizations/rbac_groups?page=<next_page>
```

When `next_page` is `null`, the last page has arrived and the loop ends. `GET /v1/organizations/rbac_roles` follows the same pattern. Member and invite lists differ: they use ID-based pagination with `before_id` or `after_id`, so a helper written for them does not fit groups or roles.